A freelance developer changed his agent, got a pass, and then realized he could not say whether the task had been passing all along. The iteration loop in Anthropic's StockPilot workshop (Code with Claude 2026) prevents that by measuring on both sides of an edit. He runs the relevant evals first for a baseline, edits `agents/starter/agent.py`, redeploys to Claude Managed Agents, and runs the same evals again:

```bash
uv run evals --agent starter --task <subset>
# edit agents/starter/agent.py
uv run deploy starter
uv run evals --agent starter --task <subset>
```

The deploy updates the agent config in about 15 seconds. He then opens the new session in the Console and reads what the agent actually did. For the slow tasks F1 and R9, baseline numbers are already in `evals/baseline_starter.json`, so he can skip running those baselines himself.